`Ctrl+W` and `Ctrl+A` widen the list in the Claude Code session picker, the list of saved conversations that `claude --resume` opens. `Ctrl+W` extends it to all worktrees of the repository. `Ctrl+A` extends it to every project on this machine. Without either shortcut, the picker shows the current worktree's sessions plus sessions started elsewhere that added the current directory with `/add-dir`.